A bike-shop repair-estimate tool needs a runbook for its one support person: what to do, in order, when a shop's attempt to connect its Claude organization comes back refused.

The tool uses linked billing in Claude Platform OAuth (beta), where the refusal arrives as `error=access_denied` on the redirect URI. The recommended sequence is:

1. Check the app itself. **Who can link** must not read "only" after the developer's organization name, and an app that isn't live needs the person on its **Test users** list.
2. Tell the shop owner that linking didn't complete, without assuming that they declined.
3. Ask them to check which Claude account they signed in with and what role they hold in the organization they want to link.
4. Send them to approve again with a new pushed authorization request.

The app's settings lead the list because those two causes belong to the developer.